Yuki maintains one catalog with a dozen plugins. One must be on every machine, one should arrive by default, one is obsolete, and the rest are optional. She has been considering splitting the catalog into several repositories.

In Claude Desktop on 3P, version 20.3155.0 or later, a single plugin marketplace entry can give each plugin its own level. Yuki sets `installationPreference` to `"by_plugin"` and lists the plugins under `plugins`, using their names from `marketplace.json` in the same letter case:

```json
{
  "source": "github",
  "repo": "acme-corp/claude-plugins",
  "ref": "a1b2c3d4e5f6a7b8c9d0e1f2a3b4c5d6e7f8a9b0",
  "credentialKind": "userGit",
  "installationPreference": "by_plugin",
  "plugins": {
    "deploy-guard": "required",
    "expense-policy": "auto_install",
    "old-reports": "not_available",
    "*": "available"
  }
}
```

The `plugins` field is valid only with `"by_plugin"`. Yuki updates every device first, because earlier versions ignore the whole entry, and she doesn't use the value in a Claude apps gateway configuration.